The enrichment leg of the lead-triage skill, in Anthropic's small-business plugin, fills in industry and company size from a lead's email domain. It applies when leads have no associated company and a lead-data connector, Apollo or Clay, is connected. Enrichment is metered, so the skill tells Claude to say how many rows it would enrich and what that costs in credits, and to run it only on the owner's yes for that run. Nothing enriched is written back to the CRM from this skill.